To find the statistical sample size calculation from a run of Anthropic's clinical-trial-protocol-skill, open `02_sample_size_calculation.json`. Similar trials, FDA guidance and recommendations are in `01_clinical_research_summary.json`, the intervention's info, status and initial context are in `intervention_metadata.json`, and protocol metadata is in `02_protocol_metadata.json`. All of these sit in the `waypoints/` directory, which the skill, published in the anthropics/healthcare GitHub repository, uses to hold every piece of analysis data in JSON or markdown form.